Mei is writing a Claude Code slash command for her research lab that asks which database a project should use. She lists PostgreSQL, MongoDB and Redis, then worries about the postdoc who uses something else. Should she spend her last option slot on a catch-all entry?

She doesn't need to. The command-development skill in the plugin-dev plugin states that with the AskUserQuestion tool, users can always choose "Other" to provide custom input, and that this option is automatic. Her question can stay as it is:

```markdown
Question: "Which database should we use for this project?"
Header: "Database"
Options:
  - PostgreSQL (Relational, ACID compliant, best for complex queries)
  - MongoDB (Document store, flexible schema, best for rapid iteration)
  - Redis (In-memory, fast, best for caching and sessions)
```

The skill advises 2 to 4 options per question, so Mei can leave the fourth slot empty or use it for another real database.